**Reusing a `ClaudeSDKClient` for multi-turn chat**

A `ClaudeSDKClient` in the Python Claude Agent SDK remembers earlier turns for as long as its `async with` context stays open. After the first turn's event stream is consumed, a second `.query()` on the same client continues the conversation, and no history has to be re-sent. The session is held in memory and dies when the process does. Below, `expense_options` is the `ClaudeAgentOptions` object for an expense-approval agent.

```python
async with ClaudeSDKClient(options=expense_options) as client:
    await client.query("Lunch with Acme, $47")
    async for _ in client.receive_response():
        pass  # consume the stream

    await client.query("What about $90?")
    turn2 = [m async for m in client.receive_response()]
    print(turn2[-1].result)
```